**Q: My past conversations and the skills I uploaded vanished from the Claude panel in PowerPoint after my Windows PC updated Microsoft 365. Did I delete something by accident?**

What you describe matches an issue that Anthropic reported. Following the September and October 2026 Microsoft 365 updates on Windows, some users of the Claude add-in found that two things were missing: their chat history and their uploaded skills. The warning appeared for Claude for PowerPoint, concerned the Windows updates specifically, and affected some users, not everyone. Anthropic said it was working with Microsoft to solve the problem and pointed affected users to interim guidance on what they and their IT team could do.